**Laptops that should go to sleep**

Field technicians at a utility company toss their laptops into bags between jobs. Their desktop support analyst wants the machines to sleep normally, and she has been emailing reminders asking people not to let Claude hold the computer awake.

A single setting replaces those emails. Claude Desktop v2.7032.0 (2026-09-22) added `keepAwakeEnabled` for third-party (3P) deployments:

```json
"keepAwakeEnabled": false
```

When it is `false`, Claude never keeps the computer awake. The keep-awake switches are hidden in all three places where they appear: Settings, the Scheduled page and the Code tab. The setting doesn't disable scheduled tasks, which stay on. Turning those off is the job of a different key, `scheduledTasksEnabled`, added in v2.110.0 (2026-09-15).